An agent loop on the Claude Messages API makes many requests, and if it shows progress updates (Claude's short status notes between tool calls), each of those requests needs the beta. Sending it only on the first call is not enough. The display setting, `thinking.display` with value `"updates"`, is still in beta on supported models such as Claude Opus 5.5. The beta to send each time is named `thinking-display-updates-2026-08-18`, written in a Python call as `betas=["thinking-display-updates-2026-08-18"]`.